A developer building a Python scheduling assistant for a chain of gyms wants Claude requests handled within the United States, without tying the app to a single Google Cloud location. He has started assembling hostnames by hand and would like less code.

The `us` multi-region endpoint of Claude Models on Google Cloud (Google managed) sends requests to any region in the United States, and the Python SDK selects it through one argument. He installs the package with `pip install -U "anthropic[vertex]"` and creates the client:

```python
from anthropic import AnthropicVertex

project_id = "MY_PROJECT_ID"
region = "us"  # Multi-region identifier: "us" or "eu"

client = AnthropicVertex(project_id=project_id, region=region)
```

Setting `region` to `"eu"` selects the European Union multi-region endpoint instead. The client authenticates with Application Default Credentials, which he might need to set up by running `gcloud auth application-default login`.